**Q: Our team has a standard slide template and a standard spreadsheet layout. Can Claude bring those into the file I already have open, or will it only approximate them?**

Claude can load them exactly, provided the template is part of a skill. A skill gives Claude specialized knowledge and workflows, and you can build one with a specific Excel or PowerPoint template. Claude for Excel and Claude for PowerPoint, two of the Microsoft 365 add-ins, can then load that template exactly into the currently open file.

The skill has to be enabled in your Claude settings, because those are the skills the add-ins have available. You can pick it by typing `/` in the add-in sidebar or simply describe your task.